**Q: I'm reconnecting our Claude Tag authorization server with an added API path, and its old bundle is available. What goes in the dialog, and is anything risky?**

Enter the same **Token endpoint** as before. For **Issuer URL**, use the audience you copied from the server's old row, or leave the field empty if the row showed none. Fill in the other values with your changes and choose the original bundle, which keeps the `profile_id` in its tokens unchanged.

The risk comes right after **Connect server**: Claude can use the connection in that bundle's places with no **Methods** or **Path prefixes** limits. Open **Edit connection** immediately and restore them. If you set **Path prefixes**, confirm that they also cover every path you added to **Allowed API paths**.